**Q: There's already prepaid credit in my Claude Console organization. If I link my Ultra plan, which money gets used up first?**

The plan's included credits go first. In a Console organization linked to a Claude Max, Ultra, or Team plan, covered usage spends the included API credits before it touches credits you purchased.

Auto-reload, the setting that adds credits to your purchased balance, follows its own rule. It looks only at the purchased balance and triggers when that balance reaches the threshold you've set. Included credits aren't part of the check, so a reload can happen even while some of your Ultra plan's $200 USD is still unspent.